# Annotated Reference: The `memory_store` Session Resource

In Claude Managed Agents, a memory store (public beta) holds small text documents that outlive a session. A session receives one through an entry in `resources`, shown here with the Python SDK:

```python
session = client.beta.sessions.create(
    agent=agent.id,
    environment_id=environment.id,
    resources=[
        {
            "type": "memory_store",
            "memory_store_id": store.id,
            "access": "read_write",
            "instructions": "User preferences and project context. Check before starting any task.",
        }
    ],
)
```

Because this is a session call, it uses the `managed-agents-2026-04-01` beta header.

**`type`** is required, and its value is `"memory_store"`.

**`memory_store_id`** is required. It takes the store's ID, which begins with `memstore_`.

**`access`** is optional. Omitting it gives `"read_write"`, under which the agent may create, edit and delete files in the store's directory. The alternative is `"read_only"`, whose strength depends on the sandbox. A cloud sandbox makes the mount read-only at the filesystem level. A self-hosted sandbox enforces it through the worker's `write` and `edit` tools and the upload path, which leaves `bash` able to change the local copy.

**`instructions`** is optional and holds up to 4,096 characters. It carries guidance about this store for this session, and it supplements the store's own `name` and `description` without replacing them.

Both optional values reach the agent without further work. For every attached store, the platform injects a short description into the system prompt, covering the name, the path, the `instructions` and the access level. A developer does not have to tell the agent that the store exists.